**I was told to window Security posture rules by `stored_at`. Why does the burst rule group by `created_at`?**

*Feels inconsistent.*

The two timestamps do different jobs in that rule. Counting by `created_at` measures how quickly the person made attestation changes. `stored_at`, the time your security information and event management (SIEM) system stored an activity, reflects your ingestion's pace instead.

Storage time still decides when to alert. Anthropic's sample burst rule counts over every Compliance API Activity Feed activity that you stored, but it alerts only for a group that holds an activity stored since the rule's last run. A late activity therefore joins a burst whose other activities you stored earlier, and its arrival makes that group eligible for an alert.